The Zapier connector for Claude supports a range of triggers, the events that start an automation. Those named in its marketplace listing include Facebook Lead Ads, Typeform, Jotform, Google Forms, Shopify orders, Stripe payments, Calendly bookings, new Google Sheets rows, Gmail or Outlook email, and webhooks. The list is introduced with the word "include," so it is not presented as complete.